**Quick one: how big can the secret be on each kind of Claude Tag Bundle credential?**

Two sizes cover all four types that the Claude Tag API can add:

| Credential type | Secret field | Maximum |
| --- | --- | --- |
| `bearer` | Each header's `value` | 8,192 bytes |
| `basic` | `password` | 8,192 bytes |
| `gcp_service_account_key` | `key` | 65,536 bytes |
| `oauth2_jwt_bearer` | `private_key` | 65,536 bytes |

The limits are counted in bytes, so measure the encoded value and not the number of characters. Anything larger makes the API return `400` without an error code, and a refused add request stores nothing. The Claude Tag API is a beta feature, limited to Claude Enterprise organizations.